The per-task field list in a status-tracker prompt tells Claude in Claude.ai what to report for every task that it finds in the connected tools. One example reads:

```
For each task, I need to see:
• Who owns it and what they're working on
• Current status (not started, in progress, blocked, done)
• Any blockers and how long they've been stuck
• Notes from their updates about plans and challenges
```

Listing these fields is part of being specific about what needs to be tracked.